**Q: Someone told me Claude's reasoning is a free scratchpad and that only the final answer costs money. True?**

That's mistaken. On the Claude API, thinking tokens are billed, and the API response reports them, so you can account for them from the response rather than guess. Tool use adds a second consideration. A tool loop is a single assistant turn spread over several requests, and thinking from the turn's earlier requests stays in the context on every model and is billed as input on later ones. When you estimate cost for an agent, remember also that `max_tokens` applies per request and doesn't bound the turn. A task budget gives Claude a target for the turn.